**Worked Example: Building a Join-and-Share Screen on a Restricted Network**

A developer is writing a React Native app with Zoom's Video SDK on a machine whose network blocks some outside hosts. The app needs to join a session and offer a share feature. The developer consults the React Native Video SDK troubleshooting notes in the partner-built Zoom plugin for Claude, from the anthropics/knowledge-work-plugins repository, at three points.

At the start, an attempt to check the quickstart remotely does not go through. The notes anticipate this: direct remote quickstart verification can fail where DNS or network access is restricted. Following their advice, the developer works from the local package plus the crawled docs/reference as the baseline and postpones the quickstart check until network access is available.

Next comes the join code. The developer opens the package README and finds `videoOptions` appearing twice in its join example. The notes identify this duplicated block as a known README quality issue and say that typed API references take priority over README snippets when the two are inconsistent. The developer therefore writes the join code from the typed references.

Sharing is the last piece. The notes report that the crawled React Native share docs explicitly label some share paths and features as "not supported". Instead of always offering the feature, the developer applies the recommended action: a runtime capability check decides whether the share feature is presented, and a fallback UI appears when the check shows it is unavailable.

Once the machine has network access, the developer returns to the deferred task and verifies the quickstart.